While designing chat storage for a car-maintenance assistant, a developer notices an unreadable blob in responses where a second model gave planning help, and wonders whether it is corrupt.

It is normal output of the Claude API advisor tool (beta, `betas=["advisor-tool-2026-03-01"]`). When the advisor model encrypts its output, the `advisor_tool_result` block has `content` of type `advisor_redacted_result`, with the fields `encrypted_content` and `stop_reason`. The encrypting advisors are Claude Opus 5.6, Opus 5.5, Opus 5, Fable 5.2, Mythos 5.2, Fable 5.1, Mythos 5.1, Fable 5, Mythos 5, Sonnet 5.6, Sonnet 5.5 and Haiku 5.5. Claude Opus 4.8, by contrast, returns plaintext as `advisor_result`.

The encrypted payload cannot be read, only replayed. The developer should store the full `response.content`, including these blocks, and append it to `messages` on the next turn.